**Q: I'm building on the Zoom Meeting SDK and would like to react when the meeting is too full to join, when its topic changes, when AI Companion status changes, or when participants get suspended. Are there events for those?**

Each has its own callback in the `IMeetingServiceEvent` interface, as listed in the Windows Meeting SDK guide of the Zoom plugin in Anthropic's `knowledge-work-plugins` repository. `onMeetingFullToWatchLiveStream` fires when the meeting is at capacity and provides a livestream URL. `onMeetingTopicChanged` fires when the meeting topic changes, `onAICompanionActiveChangeNotice` when AI Companion status changes, and `onSuspendParticipantsActivities` when participants' activities are suspended.

```cpp
void onSuspendParticipantsActivities() override;
void onAICompanionActiveChangeNotice(bool bActive) override;
void onMeetingTopicChanged(const zchar_t* sTopic) override;
void onMeetingFullToWatchLiveStream(const zchar_t* sLiveStreamUrl) override;
```